`env -u ANTHROPIC_API_KEY -u ANTHROPIC_AUTH_TOKEN` placed in front of an `ant` command unsets both credential variables for that one run. Without them in the way, the Anthropic CLI can use a login profile, meaning the Claude API sign-in saved by `ant auth login`.

```sh
env -u ANTHROPIC_API_KEY -u ANTHROPIC_AUTH_TOKEN ant models list
```

The variable has to be unset, not emptied. With `ANTHROPIC_API_KEY=""`, the blank value keeps its place in the precedence order and `ant` authenticates with an empty key.